# Decision guide: which tool answers which question about a Claude plugin

Developers of plugins (folders that package skills, MCP connectors, commands, and agents) have several testing tools in Claude Code and in the developer portal for Anthropic's directory. Each one answers a different question. The examples use a plugin folder named `expense-reports`.

**"Can I try my unpushed files in a real session?"** Use the `--plugin-dir` flag. It starts a Claude Code session with the plugin loaded from the working copy. Run it from the folder one level above the plugin:

```bash
claude --plugin-dir ./expense-reports
```

**"Do my files parse?"** Use `claude plugin validate`, which catches syntax and schema errors locally before a push:

```bash
claude plugin validate ./expense-reports
```

A manifest and component files that parse produce `✔ Validation passed`. Otherwise, the output identifies the field to correct.

**"How do results with the plugin compare to results without it?"** Use `claude plugin eval`. You write eval cases, then compare the plugin's results against a run that doesn't include the plugin.

**"Does it meet the directory's requirements?"** Use the **Validate** button in the developer portal at claude.ai/directory/manage. It runs every validation check, including the README, license, and name checks that the local command omits.

**"What still gets checked once I've submitted?"** A scan re-examines the plugin's files and performs a security scan.

Three of these are the checkpoints that come before a listing: the `claude plugin validate` command, the portal's **Validate** button, and the scan after submission.